The Claude Agent SDK runs an agent by spawning a `claude` CLI subprocess and supervising it. That subprocess owns three things: a shell, a working directory, and session files written to disk. Because of this design, each running agent is a long-lived process attached to local state. Anyone deploying the Agent SDK in production has to account for that when allocating resources, persisting sessions, and scaling across tenants.